For 32 years, a hotline for survivors of sexual violence has worked because someone who finds the courage to call reaches a trained person who knows what they're doing. William Bondurant gave that as the reason victim services staff will not be replaced with AI. Automation is meant to shorten the route to that person, making the connection "quicker, faster, and better." Bondurant is CTO of RAINN, which runs the National Sexual Assault Hotline.